**Q: With a policy hook in the claude-quickstarts OpenShell demo, what happens if the same work item gets delivered twice? Also, which other variables come with hooks?**

While the program in `ON_WORK_HOOK` decides on a session's policy, the host script `on-work.sh` holds a lock for that session, using `flock` under `ON_WORK_LOCK_DIR`. The lock keeps a redelivered work item from replacing an NVIDIA OpenShell sandbox that another run is starting a worker in.

Three more variables go with a hook. `SANDBOX_BASE_URL` is the API as the sandbox reaches it, and it defaults to `ANTHROPIC_BASE_URL`. `SANDBOX_MAX_IDLE` defaults to `60s`. `SANDBOX_APP_LABEL` defaults to `shs-openshell`.